**Q: Borders in the DCF workbook: required or optional?**

They are required. The dcf-model skill in Anthropic's financial-services repository, which guides Claude in building discounted cash flow (DCF) models in Excel, says not to deliver a model without borders and to add them around all major sections. When borders are missing, there is no section delineation and all the cells blend together, which makes the sheet hard to read. The skill judges such a model difficult to navigate, amateur-looking and not client-ready. "No borders" also appears as the fifth item in the skill's top 5 errors summary, where the remedy is professional section borders for a client-ready appearance.